**The ext-auth extensions and machine-to-machine integrations**

The ext-auth extensions for the Model Context Protocol (MCP) close a gap that machine-to-machine integrations face. Core MCP authorization is built around a user who interactively grants a client permission to access a server. Background services, CI pipelines and automated workflows have no human in the loop, so they need to authenticate without interactive user consent flows, and the extensions address that need.